# Design note: error messages our Claude Code integration should recognize

**Context.** Our tool ships Claude Code skills and configures MCP (Model Context Protocol) servers through the Agent SDK. This note groups four families of messages by what causes them, so that support staff can route reports.

**Invalid configuration from our side.** The Agent SDK's `setMcpServers()` method checks every `McpServerConfig` it receives and has five complaints:

- `"command" must be a non-empty string`
- `"args" must be an array of strings`
- `A remote server needs a "url" string`
- `A "url" needs "type": "http" or "sse"`
- `Unsupported "type"`

Each names the field at fault, so these go to whoever builds the config.

**An older server library.** `This server (Java MCP SDK 0.17.0 or older) rejected Claude Code's elicitation capability` describes the server's behavior. Servers built on that Java MCP SDK version or an earlier one can refuse the elicitation capability. Such reports go to the server's maintainer.

**A missing shell on the user's machine.** Our skills declare `shell: bash` in their frontmatter, which makes bash a requirement. Where Git Bash is absent, Claude Code prints ``Skill <name> requires bash (`shell: bash` in frontmatter) but Git Bash was not found``. Setup instructions should list this dependency.

**Decisions about a skill's shell commands.** `Not run in /<name>`, `Ran anyway in /<name>` and `[not run: blocked by hook` belong to PreSkillShellCommand decision control. They can originate in `/security-review` or in any skill that injects dynamic context, so a report should include the `/<name>` shown before anyone assumes that one of our skills is involved.